**Why runners need a proxy address that stays put**

Claude Code self-hosted runners refer to their proxy by address in two places: their hosts entries and the egress rule that restricts their outbound traffic. For that reason, pick a fixed address when preparing the VM for the self-hosted Agent Proxy (public beta). The same preparation keeps the machine dedicated to the proxy, away from runners and sessions, and restricts SSH so that only the administrator's own network can reach it.